Marco, a freelance-turned-staff video editor at a small studio on Claude Team, had connected one project folder to Claude and set it to Read only. He assumed his footage elsewhere on the drive would stay untouched if Claude began working in his desktop apps.

That assumption fails with computer use, the beta feature Anthropic announced for Team and Enterprise plans on November 20, 2026, in which Claude takes screenshots and works in apps a member approves in Claude Desktop. According to Anthropic, Claude can open, change, or delete files outside connected folders through those approved apps. Folder limits and the Read only setting don't apply.

For Marco, the decision that matters is which apps he approves. His single connected folder and its Read only setting do not restrict what Claude does to files through an approved app.